# How to surface Compliance API scope failures in a Python client

When a Console Admin API key calls a content or directory endpoint of the Compliance API (chats, files, users, groups and so on), the response is a 403. The cause is a missing scope, meaning a permission attached to the key, and the body says which one. Listing chats with such a key returns:

```json
{
  "error": {
    "type": "permission_error",
    "message": "Missing required scopes. Got: ['api:admin', 'read:compliance_activities'] Needed one of: ['read:compliance_user_data', 'read:org_audit']"
  }
}
```

**Step 1: keep the message.** `Got` lists the scopes that the key holds, and `Needed one of` lists the scopes that the endpoint accepts. This plain Python helper passes both to the operator:

```python
def describe_failure(status: int, body: dict) -> str | None:
    error = body.get("error", {})
    if status == 403 and error.get("type") == "permission_error":
        return error["message"]
    return None
```

**Step 2: match the endpoint to its scope.**

- `read:compliance_user_data` covers chats, files, projects, project attachments, sessions, users and group members.
- `read:compliance_org_data` covers organizations, roles, groups and effective organization settings.

Groups and group members fall on opposite sides of that split, so a client that reads both needs both scopes.

**Step 3: replace the credential.** Neither scope can be carried by a Console Admin API key. Only a Compliance Access Key created in claude.ai can hold them, so the remedy is to obtain that key with the scope the endpoint family requires. A standalone Claude Console organization, one with no parent organization, can't create that key and has no access to the content endpoints.